**Q: I want Claude to rank my candidate experiments, but in a way I can audit and adjust. What should the prompt look like?**

A: Ask for an editable prioritization model, meaning a ranking with its assumptions listed so you can change them. Claude Academy's AI Fluency for Scientists (beta) gives this prompt, sent in the claude.ai chat where Claude suggested five experiments:

```
Build me a prioritization model for my five experiments that I can edit. List the assumptions you are making. Let me change any assumption to see how the ranking changes.
```

Then find one assumption that is wrong for you, change it, and see whether a different experiment comes out on top. Simply asking which experiment is best gets the likeliest answer, with its assumptions hidden.